**A colleague's instructions that don't match the screen**

Two people at a bicycle-rental company compare notes and get confused. One writes a chatbot that answers riders' questions through the Claude API. The other looks after the office staff, who draft emails in claude.ai. Each one's admin advice makes no sense to the other.

They are administering different things. Claude has two kinds of organization. A Claude Console organization is for building with the Claude API, which is the chatbot developer's case. A Claude Enterprise organization is for using Claude apps such as claude.ai, which is the office manager's case. The admin features that apply depend on the kind of organization.

Before following any admin steps, each of them should settle one question: is this about code that calls the Claude API, or about people using Claude apps? The answer names the organization whose features apply.